**Where did this tool run? Span names in a Claude tool-runner trace**

The place a tool executed decides both its position and its name in a combined OpenTelemetry trace (beta) of a Claude SDK tool-runner loop. A web search runs on Anthropic's side during a request, so the Claude API reports it beneath that request's SERVER span as `anthropic.tool_use web_search`. That span arrives only on the Claude API, through a telemetry destination registered in the Console. A weather function runs in your own process, so the SDK reports it as an INTERNAL child of `anthropic.messages.tool_runner` named `anthropic.custom_tool_use get_weather`. The general patterns are `anthropic.tool_use <name>` and `anthropic.custom_tool_use <name>`.